**`SDKSystemMessage` and the `SDKMessage` union (TypeScript Claude Agent SDK)**

`SDKSystemMessage` in the TypeScript Claude Agent SDK does not cover every session lifecycle event. Of the four system message subtypes, `"init"` (session metadata for the run) is the one that belongs to it. The remaining three, `"compact_boundary"`, `"informational"` and `"worker_shutting_down"`, each have a type of their own in the `SDKMessage` union, which is the union of message types that the TypeScript SDK yields.